**CLI and Console compared in the "Agents that remember" workshop**

Anthropic's "Agents that remember" workshop gives its Managed Agents steps in two forms: commands for the preview `ant` CLI, and actions in the Console at https://platform.claude.com/. Participants keep both open side by side.

**Naming the agent and environment.** On the command line they are referred to by the variables `$AGENT` and `$ENV`. In the Console a participant picks them by the names the bootstrap script gave them, `cwc-agent` and `cwc-env`.

**Creating a session.** The amnesia demonstration needs two sessions without a memory store. One, titled "Write test (no memory)", is given sample details about a talk and a link to notes. The other, "Recall test (no memory)", is asked about them and has no idea. The CLI form captures the new session's ID with `jq`:

```bash
SES_B=$(ant beta:sessions create --agent "$AGENT" --environment-id "$ENV" \
  --title "Recall test (no memory)" --format json | jq -r .id)
```

The Console form starts at `https://platform.claude.com/workspaces/<workspace>/sessions`, where the participant supplies the title, agent and environment.

**Creating a memory store.** A memory store keeps information across sessions, and the workshop's example is called "cwc-memory". By CLI:

```bash
MEM=$(ant beta:memory-stores create --name "cwc-memory" \
  --description "My CwC attendance and resources" --format json | jq -r .id)
```

By Console, the participant goes to `https://platform.claude.com/workspaces/<workspace>/memory-stores`, presses **New Memory Store**, and enters the same name and description.